**Checking third-party skills for malicious content before they run**

An organization on the Claude Enterprise plan can have every third-party skill and plugin examined for malicious content whenever a user uploads or edits one, with the check taking place before the item is allowed to run. The check is unavailable where customer-managed encryption keys (CMEK), zero data retention (ZDR), or HIPAA configurations are in use. Claude performs it through the feature called skill scanning.